**Empty thinking text in a Claude API response**

When TypeScript code prints `block.thinking` and sees nothing, the model's default may be the reason. Opus 4.7 and later, Sonnet 5 and later, and Fable and Mythos 5, 5.1 and 5.2 return empty thinking text unless the request asks otherwise. The opt-in is `display: "summarized"` inside the `thinking` object.

```typescript
const response = await client.messages.create({
  model: "claude-opus-5-6",
  max_tokens: 16000,
  thinking: { type: "adaptive", display: "summarized" },
  messages: [{ role: "user", content: "What is 27 * 453?" }],
});
```